**`distinct_user_count` in Get Plugin Usage**

`distinct_user_count` is a number on each row returned by the Claude API's Get Plugin Usage endpoint (`/v1/organizations/analytics/plugins`). It counts the distinct users with recorded install or invocation activity for the plugin on the requested day. A user who only installed the plugin and never invoked it is included. In date-range mode, which `starting_date` turns on, the field covers the whole requested window and is recomputed as an exact distinct count. It is never built by adding up per-day values.